An Artifact version in Anthropic's Compliance API can hold more than one file, and such a version can be returned as a single ZIP archive of those files. Two kinds of Artifact are excluded from this: a Claude Doc, with `artifact_type` equal to `claude_docs`, and a Claude Sheet, with `artifact_type` equal to `claude_sheets`. For the other kinds, the ZIP archive comes from calling the Download Code Artifact Version Content endpoint, `GET /v1/compliance/apps/code/artifacts/{artifact_id}/versions/{version_id}`, with `multi_file_format=zip`.